Administrators of Claude Desktop on 3P (third-party mode) can keep artifacts opening while cutting them off from users' connectors, so that any call an artifact makes to a connector fails. They do this by turning off `artifactsConnectorsEnabled`, the boolean labeled "Allow artifact connectors", which dates from version 19.9903.0 and applies to all live artifacts (interactive pages) on a device. Shutting down live artifacts completely calls for a different key, `liveArtifactsEnabled`.